How much can a wedding-planning assistant take on before its requests grow too big? Its developer plans tools for venues, florists, caterers and seating on Claude Fable 5.1, and wants every tool input and the final summary to match an exact shape.

Structured outputs on Claude Platform covers both needs: JSON outputs shape the response, and strict tool use (`strict: true` on a tool) shapes tool inputs. On Claude 5.5 and earlier models, Claude Fable 5.1 among them, one request has three ceilings:

- 20 strict tools
- 24 optional parameters, meaning those not listed in `required`
- 16 parameters with union types, meaning `anyOf` or type arrays

The developer should budget against the whole request, since these limits apply to the combined total across all strict schemas, not to each tool or schema. Additional internal limits apply as well, so staying under these three numbers is not the only condition.